**Q: "Dreaming" in Claude Managed Agents is something that happens while an agent is mid-session, right?**

No, the timing is different. According to the description of the Code with Claude session "Memory and dreaming for self-learning agents", dreaming works between sessions. The description gives it two jobs: it verifies memory, and it enriches memory. It also names dreaming and memory together as what turns Claude Managed Agents into self-learning systems. The talk itself walks through how dreaming does this verifying and enriching, alongside design considerations for memory architectures, and a recording is offered on the session's claude.com page.